**We sell a product built on Claude in Microsoft Foundry, and our customers use Claude through it. I assumed I should just link our Azure subscription in Anthropic's portal like everyone else. Is that right?**

No, your setup is an exception. A linked cloud account is normally an AWS account, Google Cloud project, or Azure subscription that you prove you administer so that Anthropic programs can apply there. When your own customers use Claude through your product on Claude in Microsoft Foundry, however, you should not link the Azure subscription yourself.

Your Anthropic account team handles this case, and what they link is your Foundry organization. Contact them instead of starting the self-service link in the Verification Portal, where organizations request Anthropic's programs.